Tokens are not the only thing that uses up a spend cap in Claude Managed Agents. A session that runs for five hours and performs 300 web searches has accrued $0.40 for running time ($0.08 per hour) and $3 for searches ($10 per 1,000), on top of tokens priced at each serving model's list price. The platform keeps this total up to date at public list rates, calls it the list cost, and measures the session budget against it.